Each time a user of Leila's desktop assistant opens a new chat, her code launches a fresh local server process, and closing the chat kills it. She chose this to keep chats from mixing.

The Model Context Protocol (MCP), specification 2026-07-28, steers clients away from that design. A client SHOULD NOT treat a single task, thread or conversation as the lifetime boundary of the stdio process, the server process used with the STDIO transport.

The separation Leila wanted comes from elsewhere. MCP is stateless: each request holds what is needed to process it, and servers SHOULD be prepared for requests from several conversations. An open process isn't a session, and clients may interleave unrelated requests on one transport. Leila should detach process start and stop from chat open and close, and let different chats send requests through the same running process.